**The file policy's directory overlap check**

The overlap check in the browser toolset's file policy (`BetaLocalFilePolicy` in Python, `BetaNodeFilePolicy` in TypeScript, both beta) compares the download directory with the upload roots, the directories Claude may upload from. It raises a configuration error in three cases: the download directory is an upload root, sits inside one, or contains one. Symlinks can escape this check. You must ensure yourself that no symlink makes the two directories identical or nests either one within the other.